After getting video and sound working, the technical lead of a small events company is asked to add text messages, recording and live transcripts. He searches the media stream object for these and wonders where they live. In the Zoom Video SDK for Web they are reached through feature clients, which are separate objects obtained from the main client.

```javascript
const chatClient = client.getChatClient();
const recordingClient = client.getRecordingClient();
const transcriptionClient = client.getLiveTranscriptionClient();
const commandClient = client.getCommandClient();
```

`getChatClient()` gives the client for chat, `getRecordingClient()` the one for recording, `getLiveTranscriptionClient()` the one for transcription, and `getCommandClient()` the one for the command channel. The main `client` is the singleton created by `ZoomVideo.createClient()`. He then calls methods on each feature client, such as `await chatClient.send('Hello!')`.